**`data_refreshed_at`**

`data_refreshed_at` is a top-level field in the response of `GET /v1/organizations/analytics/user_cost_report`, the legacy per-user cost endpoint for Claude Enterprise organizations. Its value is the RFC 3339 timestamp of the data export from which the response was served. The field is nullable: when no export yet covers any part of the requested range, it is null, and the `data` array of cost rows is empty.

```json
"data_refreshed_at": "2019-12-27T18:11:19.117Z"
```